The retry count in Anthropic's example Python async tool loop for the Claude Messages API is 10 for a failed request, against an SDK default of 2. The loop answers slow tool calls with `status: "running"` and sends their outcomes later, so work is often in progress when a request goes out. The higher count keeps a short API overload from ending the loop at such a time. Ten retries usually take under a minute, or longer if the API says how long to wait. If the last one fails too, the loop ends and stops the running work.